An accessibility consultant wants a heads-up whenever an edit in Claude Code replaces certain existing markup in a client's site. Checking what gets added will not help him; he needs to look at what is being taken out.

Anthropic's hookify plugin defines rules in markdown files, and each condition names a `field` to inspect. For file events, four fields are available, and some apply only to particular tools:

- `file_path` is the path to the file being edited.
- `new_text` is the new content being added, for the Edit and Write tools.
- `old_text` is the old content being replaced, for Edit only.
- `content` is the file content, for Write only.

His rule therefore sets `event: file` and uses `old_text` as the field, with the limit that it covers Edit operations only. Adding a second condition on `file_path` would confine the check to the files he cares about.